**Turning off or capping thinking on Claude Fable 5.2**

*For simple calls I'd like to switch thinking off, and for hard ones set a token budget. How do I do that with `claude-fable-5-2` in the Messages API?*

Neither option exists on Claude Fable 5.2 or Claude Mythos 5.2. These models use adaptive thinking, in which the model itself decides when to think and how much, and it is always on. Claude Fable 5.1 worked the same way.

Each of these settings gets a 400 error:

```text
thinking: {type: "disabled"}
thinking: {type: "enabled", budget_tokens: N}
```

The second form is manual extended thinking. Remove both from your requests. To influence how deeply Claude Fable 5.2 or Claude Mythos 5.2 thinks, use the effort parameter.